**Quick one-liner to check that `anthropic` 1.x is installed properly in my Python env?**

Run this in the environment where 1.x is installed:

```bash
python -c "import anthropic, httpx2; print(anthropic.__version__)"
```

It confirms two things. Both imports have to succeed, which shows that the SDK and `httpx2` load correctly, and the output is the installed SDK version, which should be a 1.x number after an upgrade from 0.x. The `httpx2` name is not a typo: it is the maintained fork of `httpx`, and the `anthropic` Python SDK moved its HTTP layer to it in 1.x.